A research assistant for patent analysts runs very long Claude API conversations. Its developer has two complaints: the history grows too large, and each call uploads all of it.

Different features address these. Context editing clears older content on the server, server-side compaction summarizes it, and a message thread lets calls after the first send only new messages. All three target the same long conversations, so a developer should check whether they can be combined.

Where the thread excludes a feature the workload needs, the two should be measured as alternatives: one version with the thread, one with the other feature. If the threaded version uses a substitute in that feature's place, the substitute changes what the model reads. The developer then rechecks recall on the eval, the test set that scores quality, for example by asking about a patent discussed early in the session.